**Can't find the token in `content`**

*I turned on Resumable Messages, the response stopped at `max_tokens`, and I searched every content block for a resumption token. Nothing. Where is it?*

Look outside `content`. In a paused Resumable Messages response (beta on the Claude API, header `resumption-2026-10-08`), the token sits in `stop_details.resumption`. That field has the type `available` and holds the token. The token stands for the incomplete block, the part that Claude was still writing when the turn paused. In the Python SDK you can inspect the field on the final message of a stream:

```python
response = stream.get_final_message()
print(response.stop_details)
```

If the response was short, there might be no token at all, since the feature is intended for long responses.